# Worked example: two Go binaries, two different starting imports

A logistics team keeps two Go programs in one repository and is moving both from Amazon Bedrock to Claude Platform on AWS, the Anthropic-operated Claude API reached through an AWS account. Both programs use Claude Haiku 4.5. The `router` program calls Claude in Amazon Bedrock (`bedrock-mantle`). The `summarizer` program calls InvokeModel on `bedrock-runtime`.

**Step 1: packages.** The two programs start from different Go SDK paths and finish on the same one.

| Program | Before | After |
| --- | --- | --- |
| `router` | `github.com/anthropics/anthropic-sdk-go/v2/bedrock` | `github.com/anthropics/anthropic-sdk-go/v2/aws` |
| `summarizer` | `github.com/anthropics/anthropic-sdk-go/bedrock` | `github.com/anthropics/anthropic-sdk-go/v2/aws` |

**Step 2: model IDs.** `router` names the model `anthropic.claude-haiku-4-5`. `summarizer` uses `anthropic.claude-haiku-4-5-20251001-v1:0` behind a `global.` inference profile prefix, and a `us.` prefix would be handled the same way. Both strings are replaced with `claude-haiku-4-5`.

**Step 3: finish `router`.** Its bodies are Messages API requests today and its streams arrive as SSE (server-sent events), so neither format changes. Beyond the model ID, the team updates the base URL and the SigV4 service name, and adds the `anthropic-workspace-id` header.

**Step 4: finish `summarizer`.** It needs the same URL, signing and header edits, plus two larger jobs. The code that builds InvokeModel requests and reads their responses is rewritten to the Messages API format, which a Converse integration would also have to do. The stream reader is replaced too, because `bedrock-runtime` streams AWS EventStream while Claude Platform on AWS streams SSE, exactly as the Claude API does.